Several fields are often wanted from the same non-streaming reply of the Claude Messages API, such as its text and its token counts. A shell script gets all of them from one call by saving the JSON first and querying the saved copy as often as necessary. Saving is done with `response=$(curl -s https://api.anthropic.com/v1/messages ...)`, where the dots stand for the headers and body. Querying is done with `jq -r`, whose flag strips the JSON quotes from the output:

```bash
echo "$response" | jq -r 'first(.content[] | select(.type == "text")).text'
echo "$response" | jq -r '.usage.input_tokens'
```